A setup request in the Claude Tag API, formally Set Up Slack Channel, begins by verifying four conditions and returns `404` when one isn't met:

1. The channel belongs to the workspace.
2. The channel hasn't been archived.
3. Claude's Slack app can see the channel.
4. The app is installed in the workspace. For an organization that owns the workspace through an Enterprise Grid, the installation must be on the Grid.

Check these in Slack. The API is a beta restricted to Claude Enterprise organizations.